**Telling normal delay from a network problem**

A pause of a few seconds on the opening request is ordinary for agents in anthropics/agent-sdk-workshop, Anthropic's Python workshop on the Claude Agent SDK; the calls after it run faster. An extra 5–10 seconds in Stage 2 is ordinary too when two sub-agents (helper agents that receive delegated work) are involved, since every spawn makes a separate round-trip to the API. If the connection itself is under suspicion, the test is a plain `curl https://api.anthropic.com/`.